**Q: Once a user has connected an MCP server to my app, what are the rules for passing their data around?**

Your app is the host, the LLM application that initiates connections, and the Data Privacy principle of the Model Context Protocol (MCP) places two firm obligations on hosts. First, a host must obtain explicit user consent before exposing user data to servers. Second, a host must not transmit resource data elsewhere without user consent. Resources are the context and data that servers offer for the user or the AI model to use.

The principle adds that user data should be protected with appropriate access controls. Consent thus applies both to user data going to a server and to resource data being sent on anywhere else.